**One failure number for every problem**

Yuki is a support engineer whose skill looks up tickets through a bundled script. A missing ticket, a mistyped flag and a rejected login all end the same way, with an identical failure number, so the number alone doesn't tell the agent which problem it hit.

Meaningful exit codes solve this for scripts in Agent Skills. An exit code is the number a command returns when it ends. The script should use distinct codes for different failure types, such as not found, invalid arguments and auth failure. It should also document them in its `--help` output so the agent knows what each one means.

Yuki chooses a separate number for each of her three cases and adds a short list to `--help`. She keeps the list brief, because that text enters the agent's context window.